`mcp_server_connection` is the Claude Code OpenTelemetry event for Model Context Protocol (MCP) server connects, disconnects, and connection failures. With `OTEL_LOG_TOOL_DETAILS=1`, it records `server_name`, `transport_type`, `server_scope`, and error detail. Without that variable, it omits `server_name` and the error message. It still keeps `is_plugin`, `plugin_id_hash`, and `plugin.name`, with non-Anthropic plugin names redacted to the literal `"third-party"`, so servers that a plugin provides remain distinguishable without detailed logging.